`output_config` is the request argument that holds a task budget in the Anthropic Ruby SDK. The budget is the nested hash `task_budget: { type: :tokens, total: 64_000 }`, where `type: :tokens` gives the unit and `total` gives the amount, 64,000 tokens here. Task budgets are a beta feature of the Claude API, so the call is `client.beta.messages.create` and it carries `betas: ["task-budgets-2026-03-13"]`.

```ruby
response = client.beta.messages.create(
  model: :"claude-opus-5-6",
  max_tokens: 16000,
  output_config: { task_budget: { type: :tokens, total: 64_000 } },
  tools: tools,
  messages: messages,
  betas: ["task-budgets-2026-03-13"]
)
```